For safety analyses, what counts is the treatment a participant actually received, so everyone given at least one full or partial dose is analyzed as-treated. Anthropic's clinical-trial-protocol skill calls this the Safety population and makes it primary for every safety analysis. A different need, sensitivity analysis for one particular endpoint, is met by participants who have valid measurements both at baseline and afterward for that endpoint. The same skill, from the anthropics/life-sciences repository, calls that optional group the Evaluable population.